**Reference by surface: where you meet Claude, and what CMEK does there**

Claude Enterprise members reach Claude from several places. This guide goes through them for an organization with a customer-managed encryption key (CMEK).

**Web and mobile apps.** Chats in the unified Claude experience, the one that joins chat and Cowork, are encrypted with your key. Claude cannot operate a member's computer from these chats, because the Computer access setting is off and can't be turned on.

**Claude Desktop.** Unified-experience chats here use your key as well. The Computer access setting has no say over chats held in Claude Desktop on that computer.

**The cloud portion of a chat.** When part of a unified-experience chat runs in the cloud, OpenTelemetry export is off for that part.

**Browser.** Claude in Chrome lets Claude use a member's browser, and your key encrypts it. Its setting is reached through the **Claude in Chrome** item under **Organization settings** in claude.ai (claude.ai/admin-settings/browser-extension).

**Terminal.** Claude Code on the CLI falls under your key, message content included. Its operational telemetry is outside CMEK when it connects by way of an LLM gateway or proxy, that is, with a custom `ANTHROPIC_BASE_URL`. Giving the environment variable `DISABLE_TELEMETRY` the value `1` shuts that telemetry off.

**Claude Code on the web.** This surface is off. An owner may turn the product on, yet members still can't start new sessions.

**Slack.** Claude in Slack is off in the same manner: an admin may enable it, and Claude goes on declining requests.